**Archive is one click, so why is our admin going through a list of tokens first? This is an MCP tunnel in Claude Enterprise.**

Your admin is doing it right, because archiving leaves the tunnel's tokens unrevoked. Revoking them is a separate action, and it comes before the archive.

The person doing this needs the Owner or Primary Owner role. In claude.ai, they go to **Organization settings > Tunnels** (claude.ai/admin-settings/tunnels) and open the tunnel's page. Two sections there hold tokens: **Connect tokens** and **Setup tokens**. Each token has its own three-dot menu, and the Owner picks **Revoke** from it, one token at a time, until both lists are covered. Only then do they archive the tunnel.